**Q: I'm running `/claude-api hillclimb` on my Claude app. The status table is fine, but is there a way to look at results visually each round?**

Yes. Hill-climbing is the loop of running a fixed eval, reading failures, changing something and rerunning, and each round of it regenerates an HTML report alongside the status table. A report builder script is run on the flow directory, `.claude/hillclimb/<flow>/`, where `<flow>` names the particular hill-climbing effort. The status table gives one row per round with scores and performance numbers, while the HTML report is what you open to drill into the results. Because the builder is rerun after every round, the report covers the latest finished round as well as the earlier ones.